The Identity and access page of the tenant portal in Claude for Government is where single sign-on and the SCIM provisioning connection are managed, because both are configured at the tenant level. The routing rules that place people in an organization are also managed on that page, by tenant administrators. None of the three is handled in the organization admin portal.